**Background tasks can stop without a confirmation**

Background tasks that are still running in an idle cloud session can be stopped when someone archives that session, and there is usually no confirmation step first. The prompt was dropped for most such cases in the changes listed under Claude Code 2.1.340. The product affected is Claude Code on the web.